**Q: I'd like to try a Claude Platform MCP tunnel, but we haven't built an MCP server yet. What's the smallest thing I can point it at?**

For testing MCP tunnels (research preview), save this Python server as `mcp-tunnel/hello_server.py`:

```python
from mcp.server import MCPServer

mcp = MCPServer("hello-server")


@mcp.tool()
def hello(name: str = "world") -> str:
    """Say hello to someone."""
    return f"Hello, {name}!"


if __name__ == "__main__":
    mcp.run(transport="streamable-http", host="0.0.0.0", port=9000, stateless_http=True)
```

It exposes one tool over streamable HTTP on port 9000. To run it beside the tunnel stack, append a service under `services:` in `docker-compose.yaml`:

```yaml
  hello-mcp:
    image: python:3.13-slim
    working_dir: /app
    volumes:
      - ./hello_server.py:/app/hello_server.py:ro
    command: sh -c "pip install --quiet mcp && python hello_server.py"
    restart: unless-stopped
```

The command installs the `mcp` package and then starts the script.